`wait_for_message` and `send_message` are the client-side messaging tools in the Claude Cookbook multi-agent latency notebook, implemented in Python. `wait_for_message` blocks on the calling agent's event for up to 90 seconds; it returns "new messages below" if something arrives, or "no messages yet (waited 90s)" on timeout. `send_message` replies with the recipients that received the message and lists any that were not running.

```python
try:
    await asyncio.wait_for(hub.event[name].wait(), timeout=90)
    out = "new messages below"
except TimeoutError:
    out = "no messages yet (waited 90s)"
```